Noah's platform team has two plugins. One was uploaded by hand, and the other mirrors a repository that the developers commit to. He wants to push an urgent fix to the mirrored one by uploading files directly.

The Claude Enterprise Plugins API doesn't allow that route for the second plugin. Create Plugin Version (`POST /v1/organizations/plugins/{plugin_id}/versions`) takes uploads only for a Plugin in a `manual` marketplace. A Plugin synchronized from a repository receives its versions from the repository.

For the mirrored plugin, Noah's fix belongs in the repository, since that is where its versions originate. For a plugin in a `manual` marketplace, he can send the new files to the endpoint. His release tooling should tell the two kinds apart before it attempts an upload.